A materials planner is putting quantities into a request for bids and notices that the usage export has not refreshed in a while. She also cannot get at past purchase orders. The supplier-quote-request skill, one of the Claude for Manufacturing plugin's skills in anthropics/claude-plugins-official, handles both gaps by stating them. When usage history is stale or the export has not refreshed, Claude gives the window the data covers and its as-of date, rather than presenting an old demand picture as current. The demand picture is the history, open demand and forecast volume that go into the request. When purchase-order history is unavailable, Claude says there is no current price for comparison, rather than sourcing blind to what the plant pays today.